# Where spending can grow in self-hosted Claude Managed Agents 0.20.0

Agents on release 0.20.0 of self-hosted Claude Managed Agents can spend more than they did on 0.18.0. Four mechanisms account for the difference, and each works at a different scale.

The smallest is the individual tool call. Every call to the `web_fetch` tool triggers one extra model request, and your inference provider bills it. An agent that fetches 30 pages therefore causes 30 additional model requests. The tool is also more selective: it fetches only URLs from certain sources, so a URL that comes from elsewhere, such as a system prompt, should be sent in a user message.

Next is the size of each model request. Tools from MCP servers have input schemas, and a request can now include up to 256 KiB more of them. The effect goes beyond price, because a request that overflows the context window ends the session. The remedy is to enable only the MCP tools that a given agent needs.

The third mechanism is turn length. A turn that calls sandbox tools or custom tools does not stop at 500 model replies, so it can run without a limit. A session budget is the recommended control, and every unattended session should have one. Budget amounts are in cents, so "500" means $5.

Fan-out is the broadest of the four. Dynamic workflows are on by default in 0.20.0, and one workflow run can start as many as 1,000 agents. An agent whose `multiagent` type is `multiagent_20261001` can begin a run without being asked. Operators who leave workflows on should limit what a run spends.